**Q: I'm new to this. Am I right that even a plant with no API access can usually still feed Claude for Manufacturing, just with regular file dumps?**

Yes. Anthropic's Claude for Manufacturing plugin has a seven-tier access ladder for getting data out of plant systems, and its bottom rung, Tier 7, is the scheduled export contract: an agreed specification for files exported on a schedule. The ladder calls it "the floor that always works," and it is the path that the rest of the plugin already assumes. The reasoning is practical. A plant that can't provide an API can almost always provide a nightly CSV, because it is already producing one for somebody's Excel report.